**Design note: keeping the Claude Code context small**

Token cost in Claude Code follows context size, because Claude reads the full conversation with every request, and each batch of tool results triggers a fresh request. Prompt caching lowers the rate at which that history is re-read, but the whole history still counts toward usage, even for a single-line question late in the day. A pause that outlasts the cache lifetime causes a cache miss, and the entire context is processed again. Three decisions follow.

**What loads at the start.** CLAUDE.md, the project's instruction file, enters context when the session begins. Detailed steps for PR reviews or database migrations would therefore occupy tokens during unrelated work. Skills load only when invoked, so specialized procedures belong there, and CLAUDE.md should hold essentials only, ideally under 200 lines.

**What enters along the way.** Running tests, fetching documentation, and processing logs can flood the conversation. A subagent absorbs that output in its own context and returns a summary. Its requests still draw on usage; a smaller model for the subagent, or a single model for all subagents, reduces that cost.

**How history is shed.** The two commands for this differ in price. `/compact` summarizes the conversation and must read it to do so, which makes compacting a large context a large request in its own right. `/clear` costs nothing but starts over. Use `/compact` when continuity matters and `/clear` when a fresh start will do.